**Why the approval URL is so short**

Look at the address a customer is redirected to when approving Linked billing (Claude Platform OAuth beta) and you find just `client_id` and `request_uri`. The scope, the user profile ID and the other details are absent because `auth.claude.com` already has them. Your back end sent them directly a moment earlier, instead of routing them through the browser. That earlier call is the pushed authorization request, made with a POST to `https://auth.claude.com/v1/oauth/par`.